**Meta-summarization with Claude**

Meta-summarization is a technique from the Claude Cookbook guide "Summarization with Claude" (published August 7, 2024). The text is split into smaller, manageable chunks, Claude summarizes each chunk separately, and the chunk summaries are then combined into one overall summary, the meta-summary. The technique fits two situations: a single document that is very long, and a large number of related documents, such as several sublease agreements that belong to the same client.